**Is the claude-api skill closed inside Claude Code, or can I read it?**

*I like to see what reference material an assistant is working from. Where does this one live, and how would I pull it in?*

It's open source. The `claude-api` skill, an Agent Skill that gives Claude reference material for the Messages API and Claude Managed Agents (beta), has its source in Anthropic's skills repository on GitHub, `anthropics/skills`, at https://github.com/anthropics/skills. To install it from there, use `npx` and name the skill:

```bash
npx skills add https://github.com/anthropics/skills --skill claude-api
```

You can install it in any environment that supports Agent Skills. Claude Code users can skip the install, because the skill is already bundled there.